Elena, a bioinformatics researcher, opens many short Claude Code sessions a day through her institute's LLM gateway. This morning a message about classifier charges interrupted her, and she worries that it will stop her before every command.

It won't, once she acknowledges it. The message is Claude Code's auto mode notice that the session "isn't eligible," shown when the server's checks on actions aren't reaching the session and Claude Code makes its own classifier requests. After she presses **Enter** to continue, the notice doesn't appear again in that session.

How long the quiet lasts beyond that session depends on the notice's wording. When it named a gateway, acknowledging it keeps it from reappearing on that machine for 24 hours. To keep it out of new sessions, the gateway has to pass the server's checks through.